# Troubleshooting: Get Spend Limit Increase Request in the Claude API

These entries cover the Claude API endpoint that retrieves one spend limit increase request by its ID.

**The spend figures differ between two calls for the same request.** Check the request's status. While a spend limit increase request is `pending`, the `spend_summary` in the response is live: it describes the requester at the request's period. Treat what you read from a pending request as a current reading, and call the endpoint again when you need an up-to-date one.

**A typed JSON parser rejects `amount` or `period_to_date_spend`.** The field types in your client are probably declared as numbers. The endpoint's example response sends these `spend_summary` values as strings, `"50000"` for `amount` and `"12050.5"` for `period_to_date_spend`, beside a `currency` of `"USD"`. Declare them as strings and convert them after parsing.

**The URL ends at `spend_limit_increase_requests/` with nothing after it.** The shell variable holding the ID is empty. The last URL segment is the endpoint's only path parameter, the string `spend_limit_increase_request_id`. A response has several ID-like fields, such as `spend_limit_id` and `user_id`, so confirm that the value you pass is the ID of the spend limit increase request itself.

**You want to rule out your own client code.** Reproduce the call with curl, which passes the API key as a Bearer token:

```bash
curl https://api.anthropic.com/v1/organizations/spend_limit_increase_requests/$SPEND_LIMIT_INCREASE_REQUEST_ID \
    -H 'anthropic-version: 2026-10-21' \
    -H "Authorization: Bearer $ANTHROPIC_API_KEY"
```

Compare the URL and headers here with what your application sends.